A property-maintenance app will save a snapshot of its work-order server's tools in a database table and replay it in later requests. The developer sketching the columns has a label such as "example-mcp echo" and isn't sure what else to store.

The snapshot feeds the pinned tool list of the MCP connector, a beta Messages API feature for remote Model Context Protocol (MCP) servers. Pinning needs the `mcp-client-2026-09-15` or `mcp-client-2026-11-21` header. Each entry in the `tools` array of an `mcp_toolset` has three fields:

```json
{
  "name": "echo",
  "description": "Returns the text it receives.",
  "input_schema": {
    "type": "object",
    "properties": { "text": { "type": "string" } },
    "required": ["text"]
  }
}
```

Store `name` exactly as the server lists it, without the server name, which goes in the toolset's `mcp_server_name`. Add columns for `description` and `input_schema`. All three values come from the `mcp_tool_listing` block that a response returns when the API asks the server for its tools.